**Logging the outcome and token total of a streamed Claude reply**

A log line for a finished Claude Messages API stream might record how the response ended and how many output tokens it used. Both values come late in the stream, after the content blocks. The final `stop_reason` and `stop_sequence` sit under `delta`, and the token counts sit under `usage`. Because the counts are cumulative totals rather than increments, summing them across events overstates usage. The event that carries all of this is `message_delta`.

```sse
event: message_delta
data: {"type": "message_delta", "delta": {"stop_reason": "end_turn", "stop_sequence":null}, "usage": {"output_tokens": 15}}
```